**New to this API. How do I wipe the default Claude Code managed settings we pushed earlier?**

Use the same call that sets them, `POST /v1/organizations/claude_code/managed_settings/rbac_group_default`, and give `settings` the value `null`. That clears the RBAC group default Claude Code managed settings.

```bash
curl https://api.anthropic.com/v1/organizations/claude_code/managed_settings/rbac_group_default \
    -H 'Content-Type: application/json' \
    -H 'anthropic-version: 2026-10-21' \
    -H 'anthropic-beta: ce-claude-code-managed-settings-2026-10-06' \
    -H "Authorization: Bearer $ANTHROPIC_API_KEY" \
    -d '{"settings": null}'
```

The key in `$ANTHROPIC_API_KEY` must be an organization-level Admin API key with the `write:claude_code_managed_settings` scope. The `anthropic-beta` header is mandatory, and leaving it out produces a `404`. This is a beta API that only Claude Enterprise organizations can use.